A government request for proposals (RFP) is usually already wired for a particular vendor on the day it posts, and that vendor has been in the room for months. The result is that relationships are favored over merit. This is the argument made by Pursuit on its plugin page in the Claude marketplace on claude.com, where it serves as the background for a product meant to find public sector opportunities early.